**`tool_use.input` is echoed, not rebuilt**

`tool_use.input` holds the arguments of a tool call that Claude made. In a Claude API conversation with preserved thinking, where replayed `thinking` blocks depend on an unchanged history, that value goes back exactly as received. Any normalizing happens on a copy that serves only to execute the tool. In this Python sketch, `normalize` and `run_tool` are the app's own functions:

```python
import copy

args = normalize(copy.deepcopy(tool_use["input"]))
result = run_tool(args)
# tool_use["input"] stays untouched and is replayed as received
```